Book clubs meet by video inside a reading app, which afterward posts a summary of the discussion. A separate tab lets members chat with Claude about anything. Filling in an internal form, the developer looks for one label that describes the app's use of Claude.

No single label fits, because promptable or non-promptable classification is done per offering, not per product. It comes before serving end customers with Enterprise Frontier Safeguards (EFS), or with zero data retention (ZDR) on certain models, and each offering in a product is classified separately.

The fixed recap is non-promptable: only the developer writes the instructions, and the app enforces that. The open chat is promptable: members instruct Claude in their own words and get open-ended output. Sharing an app with the recap doesn't change the chat's status, so the form needs two rows with two different answers.